**Where does the workspace ID go for Anthropic managed Claude on Google Cloud?**

*A teammate sent me a workspace ID for Claude Models on Google Cloud (Anthropic managed) and went on vacation. I write Ruby. Where do I put it?*

Hand it to `Anthropic::GoogleCloudClient`, the Anthropic Ruby SDK's client for that offering, in one of two ways. You can pass it as the `workspace_id:` argument when you construct the client, or you can set an environment variable:

```bash
export ANTHROPIC_GOOGLE_CLOUD_WORKSPACE_ID="your-workspace-id"
```

The class ships in the main `anthropic` gem, so there is no separate Anthropic package to install. It does need the `googleauth` gem alongside it, so add that too. Keep in mind that `Anthropic::GoogleCloudClient` is in beta.